A developer building a legal research assistant wants the model to think harder on a few difficult turns of a long conversation, without paying to reprocess the whole history. On the Claude Messages API, a per-message effort change fits: it alters effort for one message and leaves the top-level setting alone.

Anthropic measured this on October 20, 2026, on Claude Fable 5.1, Claude Opus 5.5, Claude Sonnet 5.5, and Claude Haiku 5.5. The cached conversation held about 101,000 tokens, including a 20,000-token system prompt. It used the 5-minute prompt cache, a cache breakpoint on the system prompt, automatic caching, adaptive thinking, and no tools. The request with a per-message effort change read all 101,000 tokens from the cache and wrote none, exactly as an unchanged request did. For the difficult turns, the developer changes effort per message.